**In VS Code, a sign-in link in Claude's reply showed up as plain text and wouldn't open. Is that intended? I'd also like to know if diagnostics got any better for big workspaces.**

It's intended. Claude Code 2.1.319 changed VS Code so that links in Claude's replies pointing at Claude sign-in, connector or API addresses show as text with the address, instead of opening in the browser.

The same release improved the chat panel's diagnostics tool for large workspaces in three ways:

- It leaves out files with no problems.
- It returns compact JSON.
- It accepts an optional minimum severity.